Because the replacement Compose project for a Claude Enterprise MCP tunnel gets a network of its own, it does not share the Docker network of the project it replaces. That matters when the MCP servers behind the tunnel use the original project's network. In that layout, moving the host to a second project is ruled out, and the edit has to be deployed by recreating the proxy and tunnel client in place, with a gap in service. MCP servers that stay off the original network satisfy this requirement of the no-gap Docker Compose change, though its three other conditions must hold as well.